The Zoom plugin is a partner-built Claude plugin for planning, building and debugging Zoom integrations, kept in Anthropic's knowledge-work-plugins repository on GitHub. Its Video SDK skill contains a Flutter troubleshooting guide at `partner-built/zoom-plugin/skills/video-sdk/flutter/troubleshooting/common-issues.md`. That guide covers seven problem areas: join failures, SDK initialization failures, inconsistent event callbacks, inconsistent media controls, platform-specific issues, an Android compile error, and ADB (Android Debug Bridge) connection issues on physical devices.